**Keeping the progress log trustworthy**

Each new agent session takes its starting point from the progress log that earlier sessions left in memory, so the log has to be right. Suppose a search feature has been coded but not yet exercised. It stays unmarked until an end-to-end check confirms that it works, and the agent works on that one feature alone. One feature at a time, completed only after verification, is the key principle of the multisession software development pattern for the Claude API's memory tool.